**Partial match on the Claude prompt cache: what gets reprocessed, and does anything new get stored?**

Only the blocks after the matched position are processed fresh, and yes, a new entry is written at the current breakpoint, the block that carries `cache_control` in this request.

Suppose an earlier request left an entry at block 10. Your new request has 15 blocks and its breakpoint on block 15. No entry exists at block 15, so the system walks backward and hits at block 10. Blocks 1 through 10 are read from the cache, blocks 11 through 15 are processed fresh, and a new entry is written at block 15. A later request can then match block 15, provided it falls within that request's 20-block lookback window.